An in-house lawyer at a small software vendor is pleased that the draft subscription contract limits liability to a modest sum. A few pages later she finds several kinds of claims excepted from that limit, and she needs to know how much the number still does.

The saas-msa-review skill in Anthropic's claude-for-legal repository (commercial-legal plugin) addresses this as the cap-carveout interaction, where carveouts are claims that sit outside the cap. Its example is a $100K cap paired with uncapped indemnity for data breach, IP and confidentiality, which it calls functionally uncapped for the claims that actually arise in SaaS disputes. The skill tells Claude to enumerate what sits above the cap (the carveouts) and what sits below it (what is actually capped), such as general contract breach. Claude then assesses whether the capped surface is meaningful or nominal for that vendor's risk profile.